**Q: If I turn off telemetry in Claude Desktop on third-party (3P), the device ID never goes to Anthropic. Correct?**

Telemetry is only one of the routes. The device ID is the random identifier stored in the `ant-did` file, and Claude Desktop on 3P can send it in three ways:

- **Telemetry:** while essential or non-essential telemetry is on, the app sends the identifier to Anthropic together with an organization ID. Either kind being on is enough.
- **Update checks:** on macOS and Windows, these also send the identifier until you turn off auto-updates.
- **Usage analytics:** with the Enterprise Admin Console, usage analytics reports carry the identifier too.

A Mac or Windows device with telemetry off and auto-updates on therefore still sends it.